**Encryption in Claude's consumer products**

Encryption is applied automatically to the data of people who use Anthropic's consumer products, such as Claude Free, Pro and Max, and Claude Code when it is used from accounts on those plans. It covers data in two states. The first is in transit, meaning while the data is being transmitted. The second is at rest, meaning while the data is stored.